**We denied a tool in our Claude apps gateway policy for the CLI, but I want it back on in Claude Desktop. Can I override that by setting `disabledBuiltinTools` to a shorter list?**

No, that setting only adds. The gateway derives Claude Desktop's disabled tools from the bare tool-name entries in the policy's `permissions.deny`. When you also set `disabledBuiltinTools` in the policy's `desktop` block, the gateway serves the union of your value and the derived list. You can therefore switch off extra tools for Claude Desktop this way, but a tool disabled through `permissions.deny` stays disabled whatever `disabledBuiltinTools` contains. Setting `disabledBuiltinTools` in the `desktop` block needs Claude Code v2.1.232 or later on the gateway server.